Someone who has stopped using an old laptop, or who suspects an unknown login on their Claude account, needs a way to check where the account is signed in and to end those logins. Claude provides this through session management, which lists all currently logged-in devices and browsers and allows any of them to be terminated directly. Claude Code is an exception, because a terminated device stays logged in there.